**Rows 10 and 11: activities missing from your store**

Rows 10 and 11 are Look into verdicts in the Compliance API's daily Security posture check, and both follow the rules for placeholders, records that stand in for what a source lacks. Row 10 fits when `attestation` is present but the control has no stored activity, or only ones older than `attested_at`. Row 11 fits when `status` is `failed`, `current_value` is `null`, and the newest activity is absent or not `control_failed`. Your store then lacks an attestation as Failed, and you also act once when `status` leaves `failed`.